Citations for every source and links to each referenced ayah, meaning a verse of the Quran, are features claimed for one plugin in the Claude marketplace. The wording in its listing is "citing every source and linking referenced ayahs." The plugin making this claim is Quran.ai, described there as the official quran.com AI study companion from Quran Foundation.